Each morning an agent at a plant nursery looks at the screen of an old stock program and keys in deliveries. To keep long runs small, the developer's code rewrites earlier messages in the conversation before each new call. It works on Claude Haiku 4.5 through the Claude API, and the developer wants to upgrade.

Two changes in Claude Haiku 5.5 break this agent. The first concerns computer use, the feature that lets the model operate a screen: on the Claude API and Google Cloud, Claude Haiku 5.5 needs the `computer_toolset_20260801` toolset, so the tool definition has to change.

The second is preserved thinking. An agent replays the model's thinking blocks (its earlier reasoning) as part of the history, and on Claude Haiku 5.5 editing earlier turns invalidates those replayed blocks. The upgraded code should leave earlier turns unedited while it replays thinking blocks.